**Which parts of a Claude Managed Agents session can still be edited after creation?**

The update operation treats fields in three different ways:

- **Can be overridden:** `title`, `metadata`, and the session-local `agent.tools` and `agent.mcp_servers`. "Session-local" means the session's own copy of the tool and MCP server configuration.
- **Can only be changed or removed:** `budget`, the session's spend cap. Its amount is in cents, so "500" means $5.
- **Create-only:** `vault_ids`, the references to MCP credentials. An update request that sets this field is rejected.

In practice, you can rename a session or swap its tools later, but you need to decide on vaults before you call create. If your code builds update requests from the original creation payload, strip `vault_ids` out first.